Between appointments, Felix, who owns a dog-grooming salon, glances at his overview. Some parts carry colored dots, and one figure reads "n/a". He wants to know what decides the colors and what the blank means.

The business-pulse skill in Anthropic's small-business plugin assigns a status to each section of its one-page snapshot: 🟢 green, 🟡 yellow or 🔴 red. The cutoffs are written down in the file `reference/thresholds.md`, which Claude is told to read in Step 2, when it computes the metrics.

The "n/a" has a specific meaning. If a data source returned nothing, the skill has Claude mark that metric "n/a" and note it in the appendix. Felix can look in the appendix for the note about his missing figure.